As work in an Evernote account grows, it may need new notebooks and Spaces, notes moved from one notebook to another, and tags added, removed, renamed or re-parented. All of this upkeep can be done from a connected AI tool. The Claude marketplace listing for the Evernote plugin groups these actions under "Keep your account organized" and counts them among the key features of the Evernote MCP server, the link between the account and AI tools.